An equipment maker's support tool sends a long repair manual with every question and caches that shared text. The questions go to Claude in a nightly batch, and the declined ones are resent to a second model. While estimating costs, the developer assumes the retry gets the cached manual without a new write charge and looks through the refused results for a token to pass along.

There is none to find. In Claude Message Batches, which run many Messages API requests asynchronously, a refusal arrives as `succeeded` with the stop reason `refusal` and carries no fallback credit token. Without that credit, the retry on another model pays to write any cache again.

The cost estimate should therefore include a fresh cache write of the manual for the retry on the second model, for example `claude-opus-4-8`. The retry code has no credit token to send.